**We shipped a new version of our agent. How do I move an existing Managed Agents deployment onto it, and can I choose a specific version instead?**

Both are done through the `agent` parameter of the Claude API's beta Update Deployment endpoint, `POST /v1/deployments/{deployment_id}`. Passing the agent ID as a plain string re-pins the deployment to that agent's latest version:

```json
{"agent": "agent_011CZkYpogX7uDKUyvBTophP"}
```

To select a particular version, pass an `agent` object that specifies both the id and the version. Take care in unrelated updates, because including the ID string moves the deployment to the latest version. Omitting `agent` preserves the current one. The field cannot be cleared.